Inbox-manager, part of Anthropic's Small Business plugin, has a rule for handoffs whose receiving skill is not installed. It tells Claude to name the missing skill and keep the item, without dropping it or pretending it was handled. Its example:

```
2 vendor bills came in (Ferguson USD 1,847, Sid Harvey USD 612). ap-processor isn't
installed, so I've left them in "needs you" with the due dates pulled out.
```

The owner then decides whether to install the skill or handle the bills by hand.